**Can my Inference hooks server approve one tool call and block another in the same response?**

*Claude sometimes calls three tools at once. I'd like to let two through and stop the third.*

No, the verdict is all or nothing. Inference hooks, available only to Claude Enterprise organizations, send signed requests to your organization's AI security server, the HTTPS service that answers allow or deny. When Claude produces tool calls, Anthropic lists them together in one request called a tool call frame, marked `type: "tool_call"`. Your server returns a single verdict for that whole frame, so there is no per-call decision. In your example, allowing the frame allows all three calls, and stopping the third means denying the frame that contains the other two.